**Q: A colleague told me the marketing plugin's draft-content skill gives several subject lines for a newsletter and even reminds you about unsubscribing. True?**

A: Your colleague is right on both counts. For an email newsletter, the draft-content skill in Anthropic's anthropics/knowledge-work-plugins repository calls for 2-3 subject line options with open-rate considerations, and its list ends with a reminder to include an unsubscribe note. Between those two items, the draft is to contain preview text, a greeting, body sections arranged with a clear hierarchy, the text for a call-to-action button, and a sign-off.